Setup for CLI sign-in, the way to authenticate to the Claude API on your own computer, has two steps. First install the `ant` CLI, for example with the curl script for macOS, Linux or WSL, and then log in:

```bash
curl -fsSL https://platform.claude.com/install/ant.sh | sh
ant auth login
```

The second command opens your browser. Afterward the CLI keeps an access token on that computer. The token is scoped to the single workspace you selected, and it acts as you.